**Q: We use Geekbot already and I'd love to handle it from Claude. I've heard you have to be on a paid Geekbot plan for that. True? And what would I actually be able to do?**

That's correct: the Geekbot listing in the Claude marketplace states that the feature requires a Geekbot paid plan. Once Geekbot is connected to Claude, you can contribute as well as read. On the contributing side, you can submit standup reports, answer daily check-ins, and create polls and surveys. On the reading side, you can review team updates, read status reports and summarize weekly recaps.